Checking only the HTTP status can hide a broken search. When the Claude API's tool search tool, which finds deferred tools for Claude, fails during execution, the response is still a 200 and the failure is written into the body. A badly formed regular expression, for example, yields the code `invalid_tool_input` and a message such as "Invalid regular expression pattern: missing ) at position 1". To catch these cases, look through the response for `tool_search_tool_result` blocks and test whether their `content` has `"type": "tool_search_tool_result_error"`, then read `error_code` and `error_message`.